**Enumerating and removing skills from Go**

Seeing which skills exist in Anthropic's API means a GET request to /v1/skills. The Anthropic Go SDK makes it through the beta method `client.Beta.Skills.List`, and the skills arrive in a `*pagination.PageCursor[anthropic.BetaSkill]`. Removing a skill means a DELETE request to /v1/skills/{skill_id}, which is `client.Beta.Skills.Delete`, also beta. The value it hands back is an `*anthropic.BetaDeletedSkill`, not a `BetaSkill`.

```go
// listParams: anthropic.BetaSkillListParams
page, err := client.Beta.Skills.List(ctx, listParams)

// body: anthropic.BetaSkillDeleteParams
deleted, err := client.Beta.Skills.Delete(ctx, skillID, body)
```